**From environment variable to C# property**

Someone reading a deployment's environment can trace each Claude API variable to a property of the client in the Anthropic C# SDK.

| Environment variable | Default | `AnthropicClient` property |
| --- | --- | --- |
| `ANTHROPIC_AUTH_TOKEN` | None | `AuthToken` |
| `ANTHROPIC_API_KEY` | None | `ApiKey` |
| `ANTHROPIC_BASE_URL` | `"https://api.anthropic.com"` | `BaseUrl` |

Neither credential setting has a default value. The base address does have one, which makes `BaseUrl` the single property of the three with a preset value.